Needing only continuous polling, or a fresh sandbox for each session, leaves you free to pick either ready-made worker for self-hosted Claude Managed Agents (beta), since the `ant` CLI and the SDKs both handle always-on polling and sandbox per session. The picture changes once your agent uses custom tools or you want webhooks to start the worker. The CLI supports neither, so those needs lead to an SDK worker in Python, TypeScript or Go.